# Troubleshooting: The Claude Cookbook Skills Notebook Will Not Start Cleanly

This entry covers the Python notebook "Introduction to Claude Skills" in the Claude Cookbook, published October 14, 2025. Resolve any ❌ or ⚠️ warning from its installation check before continuing.

**The `anthropic` SDK is too old.** Version 0.71.0 is the minimum. Upgrade it:

```bash
pip install anthropic>=0.71.0
```

Restart the Jupyter kernel afterward; that restart is how the notebook picks up the new version.

**Dependencies are missing.** Walk back through the environment steps. From `claude-cookbooks/skills`, create the virtual environment with `python -m venv venv`, activate it (`source venv/bin/activate` on macOS/Linux, `venv\Scripts\activate` on Windows), and run `pip install -r requirements.txt` while it is active. Then check the kernel: VSCode should use `./venv/bin/python`, and Jupyter should use the kernel that matches the venv.

**`ANTHROPIC_API_KEY not found`.** The notebook raises this error when it has no key. In the skills directory, run `cp .env.example .env` and add `ANTHROPIC_API_KEY` to the new file.

**You want proof that the API is reachable.** With `client` and `MODEL` defined by the notebook's configuration cell, send a short message capped at 100 tokens:

```python
test_response = client.messages.create(
    model=MODEL,
    max_tokens=100,
    messages=[{"role": "user", "content": "Say 'Connection successful!' if you can read this."}],
)
print(test_response.content[0].text)
print(test_response.usage.input_tokens, test_response.usage.output_tokens)
```

The reply text comes from the first content block, and `usage` reports the input and output token counts.